# Reference: assembling the message that answers a Claude API wait call

With async tools on the Claude API, on a model that supports them, Claude calls the wait tool to wait for slow custom tools. The application replies in the next `user` message, built from up to three parts.

**1. The answer.** This is an ordinary `tool_result` block and can't be a running result (`"status": "running"`). Anthropic recommends the following `content`, though the API doesn't check it:

- `A result arrived.` when the message carries a late result, running or final.
- `No news. The wait ended after {seconds} seconds.` when it carries none and a call is left running. `{seconds}` is the whole seconds for which the call was held unanswered, or `0`.
- `No call is running.` when it carries none and nothing is left running.

**2. Late results.** These are later results of earlier calls. With jobs 5 and 6 running together, repeating the job ID can help Claude tell the outputs apart:

```json
{
  "role": "user",
  "content": [
    { "type": "tool_result", "tool_use_id": "toolu_03", "content": "A result arrived." },
    { "type": "tool_result", "tool_use_id": "toolu_01", "content": "Job 5: export finished." }
  ]
}
```

**3. The user's text.** A message from the user ends a hold and goes last. If a call stays running, Anthropic recommends adding a space and this text to the end of the answer's `content`:

```text
If a message from the user follows that you have not answered and it needs a tool call, make that call now. Otherwise write your reply in a response with no call, even if you can only say that the work is still running. Do not call wait in that response.
```